# How to Convey Modified Source Code Under GPLv3

These steps follow sections 4 and 5 of the GNU General Public License v3.0, which `THIRD_PARTY_NOTICES.md` in the anthropics/skills repository reproduces for FFmpeg 7.0.2. To convey a work is to propagate it in a way that lets others make or receive copies.

1. **Meet the section 4 terms.** They govern verbatim source copies in any medium and carry over to modified source. Publish an appropriate copyright notice conspicuously on each copy. Keep intact the notices about the license, about any non-permissive terms added under section 7, and about the absence of warranty. Give every recipient a copy of the license. You may charge any price or none, and may offer support or warranty protection for a fee.
2. **Mark the change.** Add prominent notices that you modified the work, with a relevant date.
3. **State the license.** Add prominent notices that the work is released under GPLv3 and any section 7 conditions.
4. **License the whole.** The entire work goes under GPLv3 to anyone who comes into possession of a copy, however its parts are packaged.
5. **Check interactive interfaces.** Each must display Appropriate Legal Notices, a prominent feature that shows a copyright notice and tells users about the lack of warranty, their right to convey the work, and how to view the license. If the original Program's interactive interfaces do not display them, your work need not make them do so.
6. **Decide whether a compilation is an aggregate.** It qualifies when the other works on the storage or distribution medium are separate and independent, are not by nature extensions of the covered work, and are not combined with it into a larger program. The compilation and its copyright also must not limit users' access or legal rights beyond what the individual works permit. The license does not extend to an aggregate's other parts.